In a public library's research helper, the reply box is locked for a fixed thirty seconds after each question, because the developer had no better way to know when the agent was ready. Patrons wait too long or type too soon.

Status events in Claude Managed Agents (beta) replace the timer. `session.status_running` means the agent is actively processing, so the box can lock. `session.status_idle` means the agent finished its current task and is waiting for input, so it can unlock. That event includes a `stop_reason` indicating why the agent stopped.

Threads have matching events. `session.thread_status_running` fires when a thread begins executing, and every session emits it for its primary thread, even without multiple agents. `session.thread_status_idle` means a thread finished its turn and is awaiting input, and it also includes `stop_reason`.